**Routing the `drop_block_probe.py` self-test**

The self-test in `drop_block_probe.py` proves the preserved-thinking check only for the route its requests travel. That check, used by models such as Claude Mythos 5.2, compares thinking-block signatures with the history sent. A gateway or proxy placed between the harness and the Claude API can remove the `anthropic-beta` header or the `block_binding` field. The Python probe's self-test should therefore follow the same path as production requests, using a test key and never live production traffic.